# Migration guide: updating a tool use token budget when leaving a retired Claude model

A Claude API request that uses `tools` carries an automatically included system prompt whose token count is model-specific. Changing models means changing that line of the budget. Below, each pair gives the count for a `tool_choice` of `auto` or `none` first, then for `any` or `tool`, with at least one tool provided.

**Leaving Claude Opus 4.1, Claude Opus 4 or Claude Sonnet 4?** The starting point is 313 and 315 tokens. Opus 4 and Sonnet 4 are retired everywhere except Claude Models on Google Cloud (Google managed). Opus 4.1 has that exception and Bedrock as well.

**Leaving Claude Sonnet 4.5?** Its pair is 496 and 588, the same as Claude Opus 4.5 and Claude Haiku 4.5. Its retirement excludes only Amazon Bedrock (bedrock-runtime).

**Find the destination.**

* Claude Opus 4.6 or Claude Sonnet 4.6: 497 and 589.
* Claude Opus 4.8: 290 and 410.
* Claude Sonnet 5: 354 and 474.
* Claude Opus 5 or Claude Haiku 5.5: 286 and 406.
* Claude Opus 5.5 or Claude Sonnet 5.5: 286 for `auto` or `none`.
* Claude Opus 5.6 or Claude Sonnet 5.6: 285 for `auto` or `none`.

**Compare within the mode you use.** Going from Claude Opus 4.1 to Claude Opus 5 lowers the `auto` count from 313 to 286 but raises the `any` count from 315 to 406. Going from Claude Sonnet 4.5 to Claude Sonnet 5 lowers both, from 496 to 354 and from 588 to 474. These are token counts only, so the cost also depends on each model's prices.